**Months ago we picked `high` effort for our code-review route and it has worked fine. We're about to adopt a different Claude model. Effort is effort, so there's nothing to revisit, right?**

There is. Effort, the Claude API setting for how many tokens Claude spends on a response, is calibrated differently for each model. Your `high` was chosen against the old model's calibration, so it needs testing again on the new one.

Run an effort sweep: send the same code-review requests at each level that the new model supports, then compare tokens, time and the answers themselves. Adopting a model is one trigger for a sweep. Tuning a route in your app is the other, so repeat it when you next tune that code-review route, even if the model stays the same.